Ticket lookups in an operations team's deployment assistant sometimes stall for the whole length of a rollout. The lookup goes through the MCP connector, and the rollout is a slow custom tool.

The cause lies in how the application handles the wait tool. With async tools on the Claude Messages API, the rollout call is answered with `status: "running"`, and Claude calls the wait tool when it has nothing else to do or say until a result arrives. This application always holds that call, leaving it unanswered until the rollout ends.

Holding is the normal pattern, with an exception. If the response has `stop_reason` `tool_use` and also an unfinished `server_tool_use` or `mcp_tool_use` block, the application shouldn't hold the wait call. The API runs the unfinished call only when the next request is sent, so holding delays it. The fix is to answer the wait call right away and send the request.